"Failed" and "Last check didn't finish" are risk detection messages on a self-hosted Claude Managed Agents server, and the first response is to click **Run check** or wait for the next check. A server shutdown during a check is one way for it to fail. If the failure repeats, search the server log for `call failed`, where `status` is your inference provider's answer. Then confirm that the server's inference credential can call `claude-haiku-5-5` and that you've met the provider's requirements.